"Stay within three tunnel clients" is step 1 of adding a second install when a Claude Enterprise MCP tunnel changes its certificate option. Tunnel clients are pods and hosts, counted over all installs. The step frees capacity in two cases. With two added hosts, remove one added host first. On Helm, if three tunnel clients already run, lower one install's `gateway.replicaCount` and apply the change before going further.